**Design Note: Compaction for a Long-Running Tool Runner Agent**

**Context.** Our research agent uses the Claude SDK tool runner (beta), the helper that repeats API calls and tool executions until Claude finishes. We have Python and TypeScript builds. Both stream output, and both need compaction of the conversation context during long runs. The runner supports streaming and compaction, so neither requirement forces a manual loop.

**Option A: server-side compaction.** This requires the beta `compact-2026-01-12` and a `compact_20260112` edit in `context_management`.

**Option B: compaction at a moment we choose.** The runner exposes a method in each of our languages, and both methods need the beta `compact-2026-09-04` instead of the Option A beta.

| SDK package | Method | Minimum version |
|---|---|---|
| `anthropic` (Python) | `compact_before_next_turn()` | 1.7.0 |
| `@anthropic-ai/sdk` (TypeScript) | `compactBeforeNextTurn()` | 0.127.0 |

Before adopting this option, we must confirm our model and platform in the Availability section of `https://platform.claude.com/docs/en/build-with-claude/compaction-on-demand`.

**Ruled out: the old client-side compaction option.** The runner no longer has it from Python 1.0.0 onward, and it is also absent from the TypeScript and Ruby releases that send API version `2026-10-21`.

**Decision.** The agent works in distinct phases, first collecting material and then drafting. We prefer to compact at that boundary, so we choose Option B, subject to the availability check. Both builds will pin at least the versions in the table. We will also set `max_iterations` to bound the whole loop, and a truncated turn will be re-run with a higher `max_tokens`, which the runner permits per turn.